**My agent runs on Claude Fable 5.1, and I like to hand it extra tools as the task develops and take away ones it no longer needs. I never touch the existing definitions. Will its earlier reasoning survive?**

Not if you add or remove plain tools in the tool list. Preserved thinking on the Claude API replays earlier `thinking` blocks subject to a prefix check, which requires the content before each block, tools included, to be unchanged. Putting a plain tool in or taking one out mid-conversation has the same effect as editing a definition: every thinking block produced before that point is invalidated. The report names it `tool_set_changed`. Add or withdraw tools by reference instead.